Standard Webhooks (https://www.standardwebhooks.com/) is the specification that Anthropic follows to sign Inference hooks requests. The signature lets a Claude Enterprise organization's AI security server, the HTTPS service that returns allow or deny verdicts on governed prompts, verify that a request really came from Anthropic. One condition applies: signing begins once the organization generates its signing secret. From then on, each request to the server carries a signature.